**Three subtasks over the limit**

Say one call to the custom Workflow fan-out tool lists three more subtasks than the cap permits. Anthropic's Python orchestration mode example for the Claude API runs the ones that fit, reports success, and opens the tool result with a note saying 3 subtasks were not run and should be rerun in a follow-up Workflow call. The orchestrator thus sees what was left out. The cap applies per call, not per session, and its name is `MAX_TOTAL_SUBTASKS`.

```python
subtasks = all_subtasks[:MAX_TOTAL_SUBTASKS]
dropped = len(all_subtasks) - len(subtasks)
```